**Q: I've got a plain HTML page and no bundler. I think the Zoom Video SDK UI Toolkit can load straight from a CDN. Can it?**

Yes, with no build step. The `ui-toolkit/web` skill in the Zoom plugin of the anthropics/knowledge-work-plugins repository loads a stylesheet and a UMD script from `https://source.zoom.us/uitoolkit/2.3.5-1/`, reads the toolkit from `window.UIToolkit`, and calls `joinSession`:

```html
<link rel="stylesheet" href="https://source.zoom.us/uitoolkit/2.3.5-1/videosdk-zoom-ui-toolkit.css" />
<script src="https://source.zoom.us/uitoolkit/2.3.5-1/videosdk-zoom-ui-toolkit.min.umd.js"></script>

<div id="sessionContainer"></div>

<script>
  const uitoolkit = window.UIToolkit;

  uitoolkit.joinSession(document.getElementById('sessionContainer'), {
    videoSDKJWT: 'your_jwt',
    sessionName: 'my-session',
    userName: 'User',
    features: ['video', 'audio', 'chat']
  });
</script>
```

The config passes `videoSDKJWT`, `sessionName`, `userName` and `features`. The skill still requires the JWT itself to be generated on your server, with the SDK secret kept out of client-side code.